**Questions about controlling how a Claude Code skill runs**

The answers below follow the skills reference of claude-automation-recommender, a skill in the claude-code-setup plugin. The settings go in the YAML frontmatter at the top of a skill's `SKILL.md`.

*Who can invoke a skill by default?* Both the user and Claude can. The reference recommends this default for general-purpose skills.

*How is a skill kept for the user alone?* Setting `disable-model-invocation: true` does this, and it is meant for skills with side effects such as deploy or send. The sample skill create-migration uses it:

```yaml
---
name: create-migration
description: Create a database migration file
disable-model-invocation: true
allowed-tools: Read, Write, Bash
---

Create a migration for: $ARGUMENTS

1. Generate migration file in `migrations/` with timestamp prefix
2. Include up and down functions
3. Run validation: `bash ~/.claude/skills/create-migration/scripts/validate-migration.sh`
4. Report any issues found
```

Its tool access is limited to Read, Write and Bash, and the bundled `validate-migration.sh` calls `npx prisma validate`.

*Can a skill be reserved for Claude?* Yes. With `user-invocable: false`, only Claude can invoke it, which suits background knowledge.

*How does a skill run apart from the main session?* Adding `context: fork` runs it in an isolated subagent. The `agent` field, as in `agent: Explore`, sets which agent type handles the skill once it is forked.